**If I mark a project tag "Required", that locks the cost code so nobody can mess with it, right?**

No. Tags on Claude Enterprise projects can't be locked. Anyone with "Can edit" access to a classic project can change its tags, and can clear any tag that isn't required. Setting a tag to "Required" for projects does less than locking: it applies only to new projects created on the web, so existing projects aren't affected. On the web, a required tag's value can't be removed, but it can still be changed to another value. The Admin API, in beta, can remove even a required tag. On the new version of projects (beta), only the creator or an Admin API key can tag.